**Network access for the Claude Desktop 3P telemetry collector**

To let devices reach an OpenTelemetry collector from Claude Desktop on third-party (3P), allow the collector's host on the perimeter firewall. The agent egress allowlist plays no part in this traffic, because the app doesn't check the telemetry export against it. An administrator who sets the collector address in `otlpEndpoint` can leave that host out of `allowedEgressHosts`.